Every formula in a founder's ten-year projection calculates correctly, yet Noor, the investor reading it, suspects the numbers are too good to believe. She wants specific tests for plausibility.

The audit-xls skill supplies them as logic and reasonableness checks, which run at model scope, its whole-workbook audit. The skill is part of the earnings-reviewer plugin in Anthropic's anthropics/financial-services repository. It tells Claude to flag:

- revenue growth above 100% without explanation;
- margins outside industry norms;
- terminal value above about 75% of enterprise value in a DCF (discounted cash flow valuation), which counts as a yellow flag;
- hockey-stick projections, which ramp unrealistically in the out-years;
- EBITDA (earnings before interest, taxes, depreciation and amortization) that compounds to absurd dollar amounts by Year 10;
- edge cases, where the model breaks at 0% or negative growth or at negative EBITDA, or where leverage goes negative.